**Why streamed text from Claude arrives in uneven pieces**

While a streamed reply is being displayed, one event may add a single word and another may add a phrase or a full sentence. This variation is expected. The amount delivered at a time follows the speed at which Claude produces each part of the text, so application code should not assume that each event equals one word. These variable-length pieces are the text chunks of Claude's response stream.